One random value, shared by the `cma` and `cma-server` namespaces, serves as the gateway key for the egress gateway of self-hosted Claude Managed Agents on Kubernetes:

```bash
GATEWAY_KEY=$(openssl rand -hex 32)
printf %s "$GATEWAY_KEY" | kubectl -n cma create secret generic cma-egress-gateway-key --from-file=gateway-key=/dev/stdin
printf %s "$GATEWAY_KEY" | kubectl -n cma-server create secret generic cma-egress-gateway-key --from-file=gateway-key=/dev/stdin
unset GATEWAY_KEY
```

The gateway needs a certificate authority too, a P-384 EC certificate valid for 825 days. Remove its private key file, `egress-ca.key`, when done, since it lets anyone pose as any website to sandboxes. The authority is stored as `cma-egress-ca`: a TLS secret in `cma`, a configmap with `ca.crt` in `cma-server`.